# Intake questionnaire for scoping an upgrade of self-hosted Claude Managed Agents

A platform team can size the upgrade from five answers.

**1. Does your organization have access?**
Self-hosted Claude Managed Agents requires it. Request access through your Anthropic account team. If you're already a member of a Claude Console organization that has access, sign in to the Claude Console and switch to that organization.

**2. Which release is installed?**
Find the number in the file name of the `.tar.gz` archive that you installed from. Anything earlier than 0.20.0 should be upgraded, and the releases in between can be skipped.

**3. Does only the third number change?**
If so, this is a patch release. It carries no database migration, which means no backup and no "From" changes (the release-specific changes in Anthropic's upgrade guide), and Kubernetes servers can keep running. If not, schedule a maintenance window: the server is unavailable during the switch, and the schema migration can't be undone.

**4. Kubernetes or Docker Compose, and with which customizations?**
A yes to any item for your platform adds the customized-deployment upgrade steps.

- Kubernetes: egress gateway, your own sandbox image, Files API, separate database role for migrations
- Docker Compose: agent identity, separate database role for migrations

**5. For Docker Compose, what's the project name and which Compose files are in use?**
A custom project name is exported as `COMPOSE_PROJECT_NAME`. If extra Compose files exist, `COMPOSE_FILE` lists every file, with `docker-compose.yml` and any `docker-compose.override.yml` included. For example:

```bash
export COMPOSE_FILE=docker-compose.yml:docker-compose.egress.yml
```